**Stating the effort level in every integration**

An explicit `output_config.effort` is recommended practice for the Claude Messages API. Defaults are not uniform across models, and the suitable starting level varies with both model and workload. Claude Sonnet 4.6 shows the gap: it defaults to `high`, yet `medium` is the recommended level for most applications, and setting effort explicitly avoids unexpected latency. In Python, with `client = anthropic.Anthropic()`:

```python
response = client.messages.create(
    model="claude-sonnet-4-6",
    max_tokens=4096,
    messages=[{"role": "user", "content": "Write a function that merges two sorted lists"}],
    output_config={"effort": "medium"},
)
```